**My understanding is that `inspection-to-capa` checks for repeat problems on its own, even before the quality owner has signed off. Is that correct?**

Yes. In this Claude for Manufacturing skill, the history search (step 3) runs automatically when the nonconformance report (NCR) is written, not on request, because the moment of detection is the only moment anyone is looking. It runs even while the chain is paused at Gate 1 for the quality owner's confirmation, since the search belongs to the NCR.

The skill calls whether the earlier fix held "the highest-value single line in this chain." A recurrence after a closed CAPA, meaning a corrective action already closed out, is a materially different finding from a first occurrence, and it changes what happens next.